A platform developer's nightly job stores an agent's proposal, and when nothing is found it finishes silently. He wants an ordered search and a loud failure.

The Claude Cookbook chief of staff notebook handles Claude Agent SDK plan mode (`permission_mode="plan"`, planning without executing) with a priority-based fallback in Python. Its own helper functions check streamed text (`plan_content`) first, then captured Write tool calls (`write_tool_content`), then Claude's internal plan directory `~/.claude/plans/`:

```python
final_plan, plan_source = extract_plan_from_messages(plan_content)
if not final_plan and write_tool_content:
    final_plan, plan_source = extract_plan_from_write_tool(write_tool_content)
if not final_plan:
    final_plan, plan_source = extract_plan_from_claude_dir()

if not final_plan:
    error_msg = "Could not extract plan content from any source!\n"
    error_msg += " Sources checked: message stream, Write tool, ~/.claude/plans/"
    if write_tool_paths:
        error_msg += f"\n Write tool attempted to save to: {write_tool_paths}"
    raise RuntimeError(f"Plan extraction failed: {error_msg}")
```

The `RuntimeError` lists every place checked, plus any paths the Write tool tried to save to (`write_tool_paths`).